Adaptive thinking is stable everywhere it is offered: the Claude API, Claude Platform on AWS, Amazon Bedrock, Amazon Bedrock (bedrock-runtime), Claude Models on Google Cloud in both the Anthropic managed and Google managed forms, and Microsoft Foundry. The feature, which has Claude determine per request whether to think and how much, is also eligible for zero data retention (ZDR). Restrictions apply to Covered Models.